A sales-forecasting product routes its logins through WorkOS, and the developer has added an OIDC connection so that users can come in with Claude accounts. The connection expects RS256 and turns the tokens away.

ID tokens from Sign in with Claude, a Beta Service, are signed with ES256 unless the app has been switched to RS256 in the Claude Console. WorkOS can be set to accept them. In the OIDC connection's **Advanced settings**, set the WorkOS **ID token signing algorithm** to ES256. The [WorkOS OIDC docs](https://workos.com/docs/integrations/oidc) describe the setting.

The Claude Console has a setting with the same label on the app's **Settings** tab, and the two do different jobs. The Console setting decides how Anthropic signs the tokens, while the WorkOS setting decides what WorkOS accepts. For this fix, the developer changes only the WorkOS one.